One company can hold several EU AI Act roles at the same time: it may be the provider of one AI system, the deployer of a second and the importer of a third. Because every pairing of role and risk tier brings its own set of AI Act obligations, a single company-wide label would not capture the position. Assessing role and tier system by system, rather than once for the whole company, is the core principle behind the ai-inventory skill in Anthropic's ai-governance-legal plugin, published in the claude-for-legal GitHub repository.